A brand protection manager spots a rival using a similar logo and also hears that a former employee may have taken a confidential recipe to that rival. She has used the plugin's patent check before and considers running it again.

That check, the `/ip-legal:fto-triage` skill in Anthropic's claude-for-legal ip-legal plugin, is the wrong tool here. It is a freedom-to-operate triage, a structured first look at potentially blocking patents, and it does not handle trade-secret or trademark analysis. For both kinds of question it directs the user to a different skill in the same plugin:

```
/ip-legal:infringement-triage
```

The manager should run that skill with the right mode for each problem. The logo is a trademark question, and the recipe is a trade-secret question.